The message "no response after 270s" can turn up when your application is too slow to send a `tool_result` to code that Claude is running through the Claude API. In programmatic tool calling (code execution version `code_execution_20260120` or later), a pending call waits roughly 4 minutes. Past that point it fails inside the script, the text lands in the `stderr` of the `code_execution_result`, and a supported model such as `claude-opus-5-6` typically tries the call again.

```text
TimeoutError: Calling tool ['query_database'] timed out (no response after 270s).
```

The exception raised in the code is `TimeoutError`.